Eligibility for zero data retention can come with a model-dependent condition, and Claude's self-directed reasoning mode is such a case: restrictions apply to Covered Models. HIPAA readiness is listed simply as eligible for the same mode. That mode is adaptive thinking, where Claude weighs each request and decides how much to reason. Claude Platform offers it on select models only.